`input_transformations` is a top-level array in a Claude Sonnet 5.6 Messages API response. It lists the thinking blocks that the API dropped when the request set `prefix_mismatch_behavior` to `"drop_block"` under `thinking.block_binding`, a beta option that uses the `thinking-binding-controls-2026-08-01` header. The dropped blocks are those that failed the prefix check because the system prompt, tools or earlier messages before them had changed. Dropping blocks can raise output tokens, so `"drop_block"` should be treated as a stopgap.